# Decision Guide: Which Changes to the copilot-kit-ag-ui Quickstart Need `ant apply`?

The copilot-kit-ag-ui quickstart in anthropics/claude-quickstarts runs a Claude Managed Agent named `financial-assistant` behind a CopilotKit chat. Its resources are first created with the `ant` CLI (2.0 or later): `npm install`, then `ant apply --yes agents environments` once, then `npm run dev` for the server on :8787 and the web app on :5173. What a later change requires depends on where the thing being changed is defined.

**Changing the agent's configuration or system prompt.** Both are in `agents/financial-assistant.md`, the configuration as frontmatter and the system prompt as prose. Publish the edit as a new version, then restart the server to pin that version:

```sh
ant apply --yes
```

The `--yes` flag covers the case of having no terminal for the confirmation prompt.

**Changing a visual tool's contract.** No re-provisioning is needed. The visual tools, which render charts in the chat, are defined only in `server/src/vizTools.ts` and are absent from the agent file. The `@ag-ui/claude-managed-agents` adapter registers them on each session as tool overrides, merged with the agent's own toolset.

**Looking for the container definition.** It is `environments/financial-assistant.yaml`, also a file for `ant apply`.

**Running without a lockfile.** `loadAgentIds()` in `server/src/resources.ts` normally reads the versioned agent and the environment from `claude-lock.json`. If that file is absent, it falls back to `ANTHROPIC_ENVIRONMENT_ID`, `ANTHROPIC_AGENT_ID` and `ANTHROPIC_AGENT_VERSION`.

**Trimming the system prompt.** Keep the line that tells the agent to call visual tools directly and never from inside repl scripts. A repl-wrapped custom tool call parks the session on the repl call itself, and adapter version 0.0.1 reads that state as unanswerable and interrupts. The project says to drop the line once the adapter handles repl suspension.